**Protocol era in the MCP Inspector**

Protocol era is a setting to decide for each HTTP MCP server in the MCP Inspector. Its values are `legacy`, `auto` and `modern`, and the default is `legacy`. Choosing `modern` or `auto` exercises the 2026-07-28 MCP behavior. The setting lives in Server Settings, or as `protocolEra` in the catalog file, which holds the Inspector's writable server list. An ad-hoc target takes it as a launch flag:

```
--protocol-era legacy|auto|modern
```